Residents leave machine-status notes in a laundromat app, and the developer needs a cheap check whose result has the same shape whether a note is clean or not.

Anthropic's Python function `moderate_message_with_definitions` is a suitable model. It sends the whole assessment prompt to the Claude API as one user message. The model is `claude-haiku-4-5-20251001`, a Haiku model picked for lower costs, and `max_tokens` is 200.

```python
response = client.messages.create(
    model="claude-haiku-4-5-20251001",
    max_tokens=200,
    messages=[{"role": "user", "content": assessment_prompt}],
)

text_block = next(block for block in response.content if block.type == "text")
assessment = json.loads(text_block.text)

contains_violation = assessment["violation"]
violated_categories = assessment.get("categories", []) if contains_violation else []
explanation = assessment.get("explanation") if contains_violation else None

return contains_violation, violated_categories, explanation
```

`assessment_prompt` holds the note, the category definitions and the JSON format. The function returns three values. When a note violates nothing, the second is `[]` and the third is `None`, so the app unpacks every result the same way.